The customer-escalation skill of Anthropic's customer-support plugin tells support teams to include reproduction steps whenever they escalate a bug. It calls these steps "the #1 thing engineering needs." Its guidance on writing them includes starting from a clean state, using exact values, noting the environment, capturing how often the problem occurs, and attaching evidence such as the exact text of error messages.